Yesterday Noah left Claude Code working through a long refactor with hardly any prompts. Today it says that way of working is unavailable, and retrying in the same session changes nothing.

The message concerns auto mode, where a classifier model reviews actions in place of routine permission prompts. Noah should begin with the requirements. All plans and providers qualify. A Team or Enterprise administrator may have turned it off. The model must be Claude Opus 4.6 or later, Sonnet 4.6 or later, Haiku 5.5, or a Fable model, with minimum Claude Code versions on some providers. He should also look for `disableAutoMode` in any settings file.

If those check out, Anthropic may have switched auto mode off server-side, or the server may have rejected it for his account. After either answer, the session keeps auto mode off until it ends, so Noah should start a new session later.